Starting prompt cache diagnostics on the first request of a Claude API conversation has one trap in Go: the empty struct `anthropic.DiagnosticsParam{}` results in nothing being sent. The request needs a `PreviousMessageID` that is explicitly null, and the Claude Go SDK's `.../v2/packages/param` package provides that value as `param.Null[string]()`.

```go
// sends nothing
Diagnostics: anthropic.DiagnosticsParam{},

// correct on the first turn
Diagnostics: anthropic.DiagnosticsParam{PreviousMessageID: param.Null[string]()},
```